**About 54 minutes, 200K tokens, one hour**

Three numbers govern what happens to a long conversation left unattended in the Claude Code terminal. One hour is how long the prompt cache lasts before it expires. About 54 minutes is the idle time after which Claude Code steps in, shortly before that hour is up. The size threshold is 200K tokens: a conversation of that length or more gets compacted, meaning summarized, so the user's following message avoids reprocessing all of it. Together these figures define the trigger for idle compaction in Claude Code.